**One of our analysts works with two teams, and each team has its own organization in Claude for Government. Can I add her to both?**

You can't. In Claude for Government, a user is never in more than one organization at the same time. An organization is the workspace that holds a set of users, seats, spend caps and product settings, and each person belongs to just one of them at any given moment.

Decide which of the two organizations your analyst should be in, then place her there with a routing rule on the Identity and access page. A routing rule can also move someone who already sits in another organization, so the choice can be changed later.